Claude Code's experimental beta features are largely turned off by Claude Desktop on 3P (third-party deployments) on most LLM gateway deployments. Sessions in the Claude and Code tabs run on Claude Code, but the app suppresses its experimental betas other than MCP tool search. Two further exceptions remain: the provider's Auto mode review, and the per-turn control and thinking values that sessions on newer models such as Claude Sonnet 5.5 can send in the `anthropic-beta` header.